A software company has sent Priya, the only in-house lawyer at a furniture retailer, a contract for a chatbot tool, and she wants to know whether its AI clauses match what her team is willing to accept. The vendor-ai-review skill is written for this job. It belongs to the ai-governance-legal plugin in Anthropic's GitHub repository anthropics/claude-for-legal. The skill reviews a vendor's AI terms, whether they arrive as an agreement, an addendum, or the AI provisions inside terms of service, and measures them against the governance positions the team has set. It flags training on data, liability, model changes, and consistency with the team's AI policy. The plugin's README says every output is a draft for attorney review and not a legal conclusion, so Priya still reviews, verifies and decides.